`"allow"` on a Claude Managed Agents (beta) tool-use event can come from either of two permission policies. With `evaluation` equal to `{"type": "always_allow"}`, the call passed because that policy runs calls without a check. With `evaluation` equal to `{"type": "auto", "evaluated_permission": {"type": "allow"}}`, the server checked the call and allowed it, and this form has no `reason_code`. Events recorded before `evaluation` was introduced lack the object. Read such an event as `always_allow` when `evaluated_permission` is `"allow"` and as `always_ask` when it is `"ask"`.